To remove a Claude Managed Agents (beta) environment that is no longer wanted, an application sends one request and should expect a 204 status in reply. Code that checks the response should treat 204 as the normal outcome. The request uses the `DELETE` method on the environment's ID:

```
DELETE /v1/environments/{id}
```